**Calling `accumulate_managed_agents_event` for each preview event type**

`accumulate_managed_agents_event`, the Python SDK helper for Claude Managed Agents (beta) previews, is called differently for the two preview events. An `event_start` is passed with `None`, and its result is saved under `event.event.id`. An `event_delta` is passed with the stored snapshot, and its result is saved under `event.event_id`. Neither result is stored when it is `None`. Joining the blocks' `text` gives the running preview.

```python
match event.type:
    case "event_start":
        snapshot = accumulate_managed_agents_event(None, event)
        if snapshot is not None:
            previews[event.event.id] = snapshot
    case "event_delta":
        preview = accumulate_managed_agents_event(
            previews.get(event.event_id), event
        )
        if preview is not None:
            previews[event.event_id] = preview
            text = "".join(block.text for block in preview.content)
```